A cloud engineer at a media company is pointing the Claude Office add-in at Amazon Bedrock. He has registered the company's own Entra app, opened its permissions screen, and can't work out which API to pick. For this use case he picks none.

The claude-for-msft-365-install plugin covers Bedrock workload identity federation (WIF), which is configured with the manifest key `aws_role_arn`. On that path the Entra app needs no API permissions, because the ID token alone serves as the web identity. This differs from the Outlook, gateway and keyless Foundry cases, each of which adds delegated permissions.

The rest of the registration still applies to him. The app needs its two Single-page application redirect URIs, `brk-multihub://pivot.claude.ai` and `https://pivot.claude.ai/msal-redirect.html`, and in all cases setup finishes with *API permissions* → **Grant admin consent** for the tenant.